**Support reply: "Our team moved to a new Slack channel. Can I just swap the ID?"**

Thanks for sending your configuration. For reference, this is the block you use with Anthropic's Terraform provider to manage Claude Tag (Claude's settings in Slack) through the Claude Tag API, which is in beta for Claude Enterprise organizations:

```hcl
resource "anthropic_beta_claude_tag_slack_channel" "incidents" {
  slack = {
    workspace_id = "T01ABCD2EFG"
    channel_id   = "C0123456789"
  }

  settings = {
    enabled = true

    instructions = <<-EOT
      Answer in the thread of the alert or report you're asked about.
      Lead with what's broken and who's affected, then the next step.
    EOT
  }
}
```

The block is correct. `slack` identifies the channel by Slack's own IDs, `enabled = true` switches Claude on there, and the heredoc stores the instructions once you run `terraform apply`.

Please don't overwrite `channel_id` with the new channel's ID. Aiming an existing resource at another channel is a channel replacement. If deletion protection is off, channel `C0123456789` gets removed from Claude Tag, and its sessions and memory are deleted. That loss has no undo.

Give the new channel a resource of its own. Start by looking it up with the Claude Tag API:

- If nothing is returned, add a second block with the same shape, a different name and the new channel's Slack IDs.
- If the channel is returned, someone has already set it up. You then have two safe routes: import the channel, or write into `settings` every value that you want to keep.

Skipping both routes means that the first apply clears any stored setting missing from `settings`. Cleared settings can't be restored, and clearing them can turn Claude on or off in that channel.